**Which webhook events cover scheduled deployments in Claude Managed Agents?**

Six event types track a deployment's lifecycle in Claude Managed Agents (beta):

| Event | Fires when |
| --- | --- |
| `deployment.created` | A scheduled deployment is created |
| `deployment.updated` | Its properties change, such as the schedule |
| `deployment.paused` | It is paused, by request or automatically |
| `deployment.unpaused` | It is unpaused and its schedule resumes |
| `deployment.archived` | It is archived |
| `deployment.deleted` | It is permanently deleted |

Individual scheduled runs are reported through a separate family of events whose names start with `deployment_run`. After `deployment.deleted`, nothing is left to fetch, so handle that event as final.